**Streaming Zoom RTMS audio to AssemblyAI**

Every audio buffer that the Zoom RTMS client delivers is passed on to AssemblyAI as it arrives in the Zoom plugin's example, and the resulting text is logged whenever it is not empty. When the client's leave callback fires, the transcription service is closed. Three calls on the AssemblyAI real-time object carry this out: `transcriber.sendAudio(buffer)` in `onAudioData`, `transcriber.on("transcript", ...)` reading `transcript.text`, and `transcriber.close()` in `onLeave`.

```javascript
client.onAudioData((buffer, timestamp, metadata) => { transcriber.sendAudio(buffer); });
transcriber.on("transcript", (transcript) => {
  if (transcript.text) console.log(`[AssemblyAI]: ${transcript.text}`);
});
client.onLeave(() => { transcriber.close(); });
```